**Python: turn a Claude pixel coordinate into a 0 to 1 value**

*Need relative coords from Claude's pixel output. Divide by my image's width and height?*

Divide by the resized dimensions that Claude processed. Your uploaded dimensions are only the input for computing them. Defaults below are for the standard resolution tier. Pass `max_edge=2576` and `max_tokens=4784` for high-resolution-tier models.

```python
import math


def resized_size(width, height, max_edge=1568, max_tokens=1568):
    def fits(w, h):
        return (
            math.ceil(w / 28) * 28 <= max_edge
            and math.ceil(h / 28) * 28 <= max_edge
            and math.ceil(w / 28) * math.ceil(h / 28) <= max_tokens
        )

    if fits(width, height):
        return (width, height)
    if height > width:
        resized_h, resized_w = resized_size(height, width, max_edge, max_tokens)
        return (resized_w, resized_h)

    aspect_ratio = width / height
    lo, hi = 1, width
    while lo + 1 < hi:
        mid = (lo + hi) // 2
        if fits(mid, max(round(mid / aspect_ratio), 1)):
            lo = mid
        else:
            hi = mid
    return (lo, max(round(lo / aspect_ratio), 1))


def to_relative_coordinates(
    x, y, original_width, original_height, max_edge=1568, max_tokens=1568
):
    resized_w, resized_h = resized_size(
        original_width, original_height, max_edge, max_tokens
    )
    return (x / resized_w, y / resized_h)
```

Keep asking Claude for absolute pixel coordinates in the prompt, and do the normalizing in code like this.